# Design note: the life of a GitLab token in Claude Tag

Claude Tag's GitLab connector rests on one credential, normally a personal access token that belongs to a GitLab account created just for Claude. This note follows that token from creation to use.

**Creation.** Where the token is made depends on the account type. A GitLab.com service account gets its token from the group's service account settings or through the API. A regular user serving as a bot gets it from its own profile, so the admin signs in as that user first. Either way, the value starts with `glpat-`.

**Storage and expiry.** GitLab displays the token only at the moment of creation, so the admin stores it somewhere it can be retrieved for pasting into the connector. The expiry date is set to match the organization's rotation policy.

**Use.** Agent Proxy is the component that supplies the credential at request time. It injects the token on every API request to the organization's GitLab host, and it does so at the network boundary outside the sandbox.

**Alternatives considered.** The connector's token field also takes a group access token or a project access token. Each of these has two drawbacks. It is scoped to a single group or project, and its activity appears under a GitLab-generated bot name. With the recommended service-account approach, a single token reaches every group the account has been added to, and the organization chooses the name that appears on comments and issues.